**Q: Can one agent nudge another by posting an event to its session, or by kicking off a deployment run, from sandbox code?**

Not from a `limited` cloud sandbox, once the restriction reaches it. In Claude Managed Agents (beta, header `managed-agents-2026-04-01`), three actions share one rule there: sending session events, running a deployment, and unpausing a deployment. With a key from the session's organization, the Claude API returns 400. With a key from another organization, it returns either 400 or 403, so error handling should allow for both. The error reaches sandboxes in stages from December 14, 2026. If these calls succeed in your sandbox at the moment, move them out anyway.